**Q: Do I have to remember to type a slash command every time I want the `claude-api` skill?**

No. The `claude-api` Agent Skill, which gives Claude current Claude API reference material, activates automatically in three cases.

First, your code imports an Anthropic SDK: `anthropic` for Python, or `@anthropic-ai/sdk` for TypeScript/JavaScript.

Second, you ask Claude to help build, debug or optimize something with the Claude API, an Anthropic SDK or Claude Managed Agents (beta).

Third, you add, modify or tune a model reference or a Claude feature in a file. Those features include prompt caching, adaptive thinking, compaction, tool use, batch, files, citations and memory.